The merger of Claude Cowork and chat, announced on September 16, 2026, asked little of existing users, according to Anthropic. People who mostly use chat do not have to do anything different. People who had been working in Cowork find everything where they left it, namely their chats, projects, artifacts, connectors, and skills, and can pick up where they left off when they open the app.